**Turning an approve-or-reject decision into a Managed Agents event**

Picture a review screen that lists tool calls paused with `"evaluated_permission": "ask"` in a Claude Managed Agents session (beta `managed-agents-2026-04-01`). A person clicks approve or reject, or the developer's own rule decides, and if no one is watching the run the client rejects. To transmit the decision over HTTP, the client copies the paused event's `id` into `tool_use_id` and writes `allow` or `deny` into `result`. The event that carries these two fields is `user.tool_confirmation`:

```json
{ "type": "user.tool_confirmation", "tool_use_id": "sevt_abc123", "result": "deny" }
```